**If I say yes to sharing my transcript in a Claude Code survey, it always goes to Anthropic, right?**

Not always. Agreeing to share from a survey prompt, such as the session quality survey, normally makes Claude Code upload the session transcript to Anthropic. In three situations it writes a local archive in place of the upload:

- You're using a third-party provider.
- The session runs through a Claude apps gateway.
- No Anthropic credentials are available.

So the destination depends on how your session is connected. If either path fails, whether the upload or writing the archive, Claude Code shows `Couldn't share the transcript.`